**I'm writing a nightly job that reads our agent list from `ant`, and teammates run different CLI versions. Which output format should the job consume?**

Use `--format jsonl`. That is the format scripts should read for both lists and streams from the Anthropic CLI (`ant`):

```sh
ant beta:agents list --transform '{id,name,model}' --format jsonl
```

YAML is the wrong choice for your situation. In `ant` 2.17.0, the `yaml` form of lists and streams changes to one YAML list, so a parser would see one shape from versions before 2.17.0 and another from that release. The `--transform` flag in the example is optional; it is a GJSON path that runs on each item and keeps only `id`, `name` and `model`.